The `/pre-meeting` skill in Anthropic's Claude for Financial Advisors plugin takes outside content for talking points only from a connected, vetted provider, for example Capital Group or BlackRock, cited to what that provider returned in the run. Claude's own web searches and memory are excluded, on the reasoning that unverified content that sways a client's decision is a liability. If no such provider is connected, a market topic is a plain-English discussion point with no outside source. Should the advisor ask for articles, Claude is to search as asked and say in chat that the results are from the web and not vetted.